People describe pages more loosely than a fetch requires: someone may ask Claude to read the README of the anthropics/anthropic-sdk-python repository and paste no link. A model such as `claude-opus-5-6` handles this on the Messages API in two moves, first running a search to find the document and then fetching the result it found. The behavior depends on both tools being enabled in the request's `tools`: the web search tool (`web_search`) and the web fetch tool (`web_fetch`).